An application that sends some work to `claude-haiku-4-5-20251001` and other work to `claude-opus-5-5` can give both models packaged domain expertise that loads on demand. No compatibility check by model is needed for this, since availability covers all Claude models. The Claude Platform feature with that coverage is Agent Skills: modular capabilities made of instructions, metadata and optional resources that Claude draws on automatically when they are relevant.